In a planning meeting at a music-licensing search company, someone assumes that an admin's signature on Anthropic's new terms will switch the company's workspaces over, so routing work for eligible record labels is scheduled for the same afternoon. The company has never had a no-retention arrangement with Anthropic.

The schedule is missing a step. Offering zero data retention (ZDR) to end customers with traffic separated by workspace requires Legacy ZDR. Without it, the organization's workspaces have standard data retention, and accepting the **Platform Zero Data Retention terms** alone leaves them that way.

The company should ask its Anthropic account team about getting Legacy ZDR before it separates traffic. If anyone doubts the current state, a new workspace's setting on the Data retention page in the Claude Console (https://platform.claude.com/data-controls/retention) shows whether Legacy ZDR is in place.